The aggregator step of a parallelization workflow gives Claude a narrower job than the original task. Because specialized parallel requests have already produced detailed evaluations, Claude does not need to compare the options from scratch. It can focus on evaluating the analysis results that were gathered and on identifying the most promising option among them, such as the best material for a part.